Oskar is debugging a service with Claude Code and sees two different outcomes. For one log file Claude gets the opening portion plus a notice, and for a bigger one it gets an error. He suspects a bug.

Both are the Read tool's normal responses to going over its default limits:

* When a whole-file read exceeds the token limit for one call, Claude receives the first page with a `PARTIAL view` notice. The notice says how much of the file arrived and how to read more with `offset` and `limit`.
* When the whole file is over 256 KB, or a read using `offset` or `limit` exceeds the token limit, Claude receives an error. It tells Claude to read a portion with `offset` and `limit`, or to search for specific content with the Grep tool.

For the bigger log, Oskar can ask Claude to search for the error string.